**Q: We run long conversations on Claude Fable 5.1 through the Messages API. In dollars, how much does it matter how we change instructions or effort partway through?**

Anthropic measured this in October 2026 on a cached conversation of about 101,000 tokens, with the 5-minute cache, no tools, and adaptive thinking. These are prompt-side costs for one Claude Fable 5.1 request, from the `usage` fields at list prices:

| Change | Cost (USD) |
| --- | --- |
| System prompt edit | $1.26 |
| Mid-conversation system message | $0.026 |
| Top-level effort change (to `low`) | $1.02 |
| Per-message effort change | $0.025 |

The system prompt edit rewrote all 101,000 tokens, and the top-level effort change rewrote 81,000. The two cheap options read the entire cached conversation.